The PHP developer of a parking-garage pricing tool opens one network door for her agent's script, the address of Claude's API, and assumes every request through it will now succeed.

That assumption is wrong for Claude Managed Agents (beta). In a cloud sandbox with `limited` networking, the setting `allowed_hosts` determines whether sandbox code can reach `api.anthropic.com`. PHP and Java spell it `allowedHosts`, while C# and Go spell it `AllowedHosts`. Reaching the host is not the same as being accepted by it.

The Claude API restrictions on limited sandboxes apply in exactly her case: the setting lets sandbox code reach `api.anthropic.com`, and that code calls the Claude API. A call can then fail even with a valid key and an allowed host. She should check which of the script's calls are affected and move them out of the sandbox before December 14, 2026.